How complete is an SDK's feature set, how well does it support the protocol, and what commitment stands behind its maintenance? The Model Context Protocol (MCP) uses these three measures to classify its official SDKs, and the result is the SDK's tier. A developer comparing the official MCP libraries for two languages can look at the tier label, such as Tier 1 for Python or Tier 3 for PHP in the 2026-07-28 MCP documentation.